**Q: What lets the worker post tool results back to a Managed Agents session? Some special token?**

The environment key does. In a Claude Managed Agents (beta) self-hosted sandbox, the environment key authorizes posting custom tool results, meaning the `user.custom_tool_result` events that answer the agent's `agent.custom_tool_use` calls. Your Claude API key therefore stays off the worker host. A Python worker authenticates its client like this:

```python
import os
from anthropic import AsyncAnthropic

environment_key = os.environ["ANTHROPIC_ENVIRONMENT_KEY"]
client = AsyncAnthropic(auth_token=environment_key)
```

There is one exception. On Claude Models on Google Cloud (Anthropic managed), you write your own worker, and it uses Google Cloud credentials instead of the environment key.